# Questions and Answers: Remote HTTP Servers in the MCP Inspector

*How do I point the MCP Inspector at a Model Context Protocol server that is already running remotely?*

Pass its address with `--server-url` and state the transport. With no mode flag, this starts the Web client:

```bash
npx @modelcontextprotocol/inspector --server-url https://api.example.com/mcp --transport http
```

*Can I call one of that server's tools from a shell script?*

Yes, through the CLI client. The following command invokes `get_weather` with the argument `city=Boston`, asks for JSON output and hands it to jq, which selects the `result` field:

```bash
npx @modelcontextprotocol/inspector --cli https://api.example.com/mcp --transport http \
  --method tools/call --tool-name get_weather --tool-arg city=Boston --format json | jq .result
```

In this form the URL comes directly after `--cli`. The `--method tools/call` flag picks the operation, while `--tool-name` and `--tool-arg` identify the tool and its input.

*Will the connection act differently in the script than it did in the browser?*

It will not. The Web, CLI and TUI clients share one core, which gives them identical transports, configuration files, on-disk OAuth state and protocol-era negotiation between legacy and modern 2026-07-28 operation.

*Is there a way to run a long series of commands over a single connection?*

That is the purpose of `mcpdo`, which the `@modelcontextprotocol/inspector` package installs alongside the Inspector. It is a connection client: it connects to a server one time and holds the connection open while many commands run. It is built on the same core as the three clients, but it is experimental.